A freelance developer has inherited a tutoring app for iPhone that embeds live video lessons through Zoom's Video SDK. The client's bug list is a jumble, and she wants a way to sort it before fixing anything.

The Zoom plugin, a Claude plugin kept at `partner-built/zoom-plugin` in Anthropic's `knowledge-work-plugins` GitHub repository, has a Video SDK skill with a short iOS troubleshooting guide, `skills/video-sdk/ios/troubleshooting/common-issues.md`. It groups common problems into four areas:

- joins that fail with a token or auth error;
- media controls that appear stuck;
- a participant list or video tiles that fall out of sync;
- build or runtime binary issues.

Each area comes with two checks. She can file every ticket under one of the four headings and then run the checks listed for that heading.